**Q: My manager wants me to script changes to Zoom workspace settings, photos and the calendar free/busy option. Which endpoints handle those?**

Five operations under the Workspaces tag of the Zoom Rooms API apply, going by the inventory in the partner-built Zoom plugin (`rooms.md`, repository anthropics/knowledge-work-plugins):

```
PATCH  /workspaces/settings
POST   /workspaces/settings/photos
DELETE /workspaces/settings/photos
GET    /workspaces/users/{userId}/calendar/settings
POST   /workspaces/users/{userId}/calendar/settings
```

The PATCH, `updateWorkspaceSettings`, updates workspace settings. On the photos path, POST adds a workspace photo and DELETE deletes workspace photos. The calendar path includes a `userId`: GET retrieves the workspace calendar free/busy event, and POST sets it. All five paths are relative to `https://api.zoom.us/v2`.